**Oversized request to the Messages API: it gets truncated to fit, right?**

No, it fails with an error. A request to the Messages API or the Token Counting API that goes past the size limit comes back with a 413 status and the error `request_too_large`. On the native Claude API, that limit is 128 MB, raised by Anthropic from the earlier 32 MB. If you see a 413 `request_too_large` response, the request was over the size limit and needs to be made smaller before it can go through.